**Q: Request list is built. Which Python call sends it to Claude as a batch, and what comes back?**

Pass the list to `client.beta.messages.batches.create`, the beta method of Anthropic's Python SDK that the Claude Cookbook's batch processing tutorial (October 8, 2024) uses for the Message Batches API:

```python
import anthropic

client = anthropic.Anthropic()

batch_requests = [
    {
        "custom_id": "question-0",
        "params": {
            "model": "claude-sonnet-5-5",
            "max_tokens": 1024,
            "messages": [{"role": "user", "content": "Why do leaves change color in autumn?"}],
        },
    }
]

response = client.beta.messages.batches.create(requests=batch_requests)
print(response.id, response.processing_status, response.created_at)
```

The returned object describes the batch. Its `id` identifies the batch (the tutorial's run printed `msgbatch_01GgqTz9XzriGNHzTSGZsJJ8`), `processing_status` gives its state, and `created_at` is the creation timestamp. Keep the `id`, because later calls use it to check status and fetch results.